Before each coding session, the developer of a climbing-gym membership app pastes in a homemade cheat sheet so that Claude can help write calls to the Claude API. She assembled it by hand from several long pages, and trimming it down took an evening she would rather have spent on the app.

Anthropic provides a ready-made alternative named "API primer for Claude ingestion". It is a concise API guide, and its intended reader is Claude. Ingestion here means that the model takes the text in as input. Brevity and a model audience are the two things her cheat sheet was trying to achieve.

The primer is at https://platform.claude.com/docs/en/claude_api_primer. She gives its content to Claude in place of her notes. When she needs an index of the documentation, llms.txt at https://platform.claude.com/llms.txt serves that separate purpose.